`generate-qbr` is one of the skills in EULER for Partner Managers, a plugin in the Claude marketplace. It uses EULER MCP tools to generate a Quarterly Business Review (QBR) document for a specific partner. The skill's description says to use it whenever the user mentions a QBR, a quarterly review or a partner business review.